**`hipaa`, `inference_hooks`, and `fallbacks` in `unsupported`**

`hipaa`, `inference_hooks`, and `fallbacks` can appear in `error.details.unsupported` when the Claude API answers a message thread request (beta) with a 400 `thread_unsupported_request` error. `hipaa` means that the organization has HIPAA readiness enabled, and `inference_hooks` means that it has Inference hooks turned on; message threads don't support organizations in either state. `fallbacks` means that the request sets `fallbacks` and that the organization can't use `fallbacks` with threads.